**Q: We pin our Opus version on Bedrock, and after an update `/model` started showing older versions too. Why, and can I control the list?**

That is a change from Claude Code 2.1.345. On Bedrock and Vertex, `/model` now also lists versions older than the one you pinned with a setting such as `ANTHROPIC_DEFAULT_OPUS_MODEL`. To set your own list, use `modelPicker`.

You may notice new warnings on Bedrock and Vertex from the same release. Claude Code warns when your region settings don't fit your model, and it also warns when only some of your model settings have `[1m]`.